The chat assistant on a travel agency's booking site stopped working after a deployment, and the support engineer on call is about to comb through the code that decides when chat is offered. The site embeds Zoom Virtual Agent. The `virtual-agent/web` skill of the Zoom plugin in Anthropic's knowledge-work-plugins repository sets a different order of work. One of its hard guardrails says: "Keep CSP and script host policy validated before debugging business logic."

CSP stands for Content Security Policy. Under this rule the engineer validates the site's CSP and its script host policy first, and opens the agency's own business logic only after both check out. CSP-safe deployment is one of the topics that the skill lists in its description, and the skill also links to a troubleshooting file, `troubleshooting/common-issues.md`.